One `null` or object value that the settings schema rejects, in any entry under `pluginConfigs`, causes the Claude Code CLI to drop that entire key with a settings warning, and options stored there then read as unset. Ordinary typos are treated the other way: writing `1` or the string `"true"` still enables the restriction, since only absence or `false` means off. Both rules apply to the `sec-default` options `forceHotReloadPrompt` and `allowManagedModsOnly`; for the latter, a host's setting is still read when the rejected value belongs to something else.